The **Compliance API** section may be absent from the Claude Console's **Compliance** page, or the page may return a page-not-found error, for a Claude Console organization on the Claude API. Two checks come first: that you have the admin role, and that the organization has no parent organization. When both hold, the organization might be ineligible for self-service enablement of the Compliance API. Contact the account team or Anthropic support (https://support.claude.com).